Getting from a forwarded refund email to a closed case takes two lookups, two approvals, a send and a report in one worked example from Anthropic's Small Business plugin. PayPal is checked first for the transaction and HubSpot second for the contact. Next comes a draft reply, which the owner reviews and approves before a separate request for refund approval. Sending through Gmail, logging a note in HubSpot and a brief final report complete the sequence. This is the refund-request example of the ticket-deflector skill.